**A `SessionStart` + `compact` configuration that runs `git status --short`**

This Claude Code hook configuration registers a command on the SessionStart event with the `compact` matcher, so it runs right after each compaction of the conversation. The command, `git status --short`, lists uncommitted changes, and its output is placed back into context. Hooks are registered in a settings file such as `.claude/settings.json`, and `/hooks` confirms the registration.

```json
{
  "hooks": {
    "SessionStart": [
      {
        "matcher": "compact",
        "hooks": [{ "type": "command", "command": "git status --short" }]
      }
    ]
  }
}
```